Fast mode works with Claude Mythos 5.2 and speeds up the model's output in Messages API requests. It is charged at premium pricing rather than at the model's base rates of $8 / MTok input and $40 / MTok output. Claude Mythos 5.2 itself has a moderate comparative latency rating and can be used only by organizations verified through Anthropic's verification programs.